**Who reviews flagged cases?** offers two answers when the Claude Console shows it for a Claude Platform workspace on Anthropic-managed storage. Choosing **Anthropic** turns on Anthropic Human Review, so a small, specialized team at Anthropic can review what automated safety monitoring (the systems that look for misuse patterns) finds. Choosing **My organization** turns Human Review off. With Enterprise Frontier Safeguards (EFS, in beta), Human Review is always off.